**Keeping other clients from sending model requests through the Claude apps gateway**

A Claude apps gateway can answer `403` to any model request that arrives without a particular header, one that Claude Code attaches once the organization's managed settings are loaded. This turns away most programs that are not Claude Code, though not all of them: a client that reproduces the header is let through. Two conditions apply, namely Claude Code v2.1.340 or later on each gateway replica and one or more policies that carry Claude Code settings. The switch for this behavior is `require_loaded_settings`, placed next to `policies` under `managed` in `gateway.yaml`:

```yaml
require_loaded_settings: true
```